**Q: What periods does the cash-flow-snapshot forecast cover, and how does it get to a net number for each?**

The cash-flow-snapshot skill in Anthropic's Small Business plugin forecasts three windows: 0–30 days, 31–60 days and 61–90 days. Each window is computed the same way.

Expected inflows are the AR (accounts receivable) due in the window, adjusted for mean payment lag, which is the average number of days from invoice or transaction date to receipt. Expected outflows are the AP (accounts payable) due in the window plus the fixed costs falling in it. Net cash position is inflows minus outflows, and a confidence band is then applied to that figure.